**How the feasibility prompt uses the kit's README**

`prompts/00-feasibility.md` in Anthropic's Claude Code Migration Kit tells Claude to read `[kit path]/README.md`, which defines the six-step migration process, and to open its report by restating those six steps in one line each. After that opening index, the README is "your rubric, not your evidence." Claude cites it only to name the step being applied and never to support a claim about the surveyed repo. The case-study numbers in the README are not estimates for that repo. The prompt adds: "Don't run the other prompts yet."